# The `anthropic_rbac_roles` data source in the Anthropic Terraform provider

The Anthropic Terraform provider manages an Anthropic organization and its Claude Managed Agents resources as code. It is published under the source address `anthropics/anthropic` and is in public beta, so continued development may bring breaking changes that require configuration updates. Among its data sources, the Terraform constructs that read existing information into a configuration, is `anthropic_rbac_roles`. It reads RBAC (role-based access control) Roles and returns them as a list in an attribute named `items`, which is read-only.

Every entry in `items` describes one role through five attributes, none of which a configuration can set:

| Attribute | Type | Content |
|---|---|---|
| `id` | String | The ID of the RBAC Role |
| `display_name` | String | The name of the RBAC Role |
| `source` | Attributes | Whether the role is built-in or custom |
| `created_at` | String | When the role was created |
| `updated_at` | String | When the role was last updated |

The two timestamps have the same format. Both `created_at` and `updated_at` are RFC 3339 datetime strings, with the first marking the role's creation and the second marking its most recent update.

The `source` attribute differs from the other four because it is a nested object rather than a string. It contains two nested attributes, `built_in` and `custom`. These two are not guaranteed to remain the only kinds of role. The provider's documentation states: "More values of `type` may be added, so do not treat every role that is not `built_in` as `custom`."